**`new Vertex\Client()` won't work in PHP**

*Trying to call Claude on Google Vertex AI from PHP. PHP refuses to let me instantiate the client with `new`. What's the trick?*

The Vertex AI client in the Anthropic PHP SDK has a private constructor, which is why `new` is refused. Build it through the static `fromEnvironment()` method. The client also needs Google's auth library, so install that first:

```bash
composer require google/auth
```

Then pass a region and your project ID as named arguments:

```php
use Anthropic\Vertex;

$client = Vertex\Client::fromEnvironment(
    region: 'global',
    projectId: 'my-project-id',
);
```

Replace `my-project-id` with your own project's ID. The argument names are `region` and `projectId`, the second in camelCase.